**First week with the Anthropic Python SDK. Where does the tier setting go, on the client or the request? And how do I see what I got?**

It goes on the request, as the `service_tier` argument to `client.messages.create`. The tier that the Claude API assigned comes back in `message.usage.service_tier`:

```python
client = anthropic.Anthropic()

message = client.messages.create(
    model="claude-opus-4-8",
    max_tokens=1024,
    messages=[{"role": "user", "content": "Name three prime numbers."}],
    service_tier="auto",
)
print(message.usage.service_tier)
```

Here Claude Opus 4.8 is called with `"auto"`, which uses Priority Tier when available and falls back to standard. Priority Tier needs an existing capacity commitment; those are no longer sold, and service tiers are marked legacy.